The `token_file` login method points a self-hosted Claude Managed Agents server at a file containing a HashiCorp Vault token. Its setting is `secret_store.token_file` (`CMA_SECRET_STORE__TOKEN_FILE`), and the value is the file's path. Another process, such as Vault Agent, keeps the token current. With `secret_store.type: hashicorp_vault`, exactly one login method must be set, so `token_file` cannot be combined with `kubernetes` or `approle`.

```yaml
secret_store:
  type: hashicorp_vault
  prefix: agents/
  address: https://vault.example.com
  token_file: /var/lib/vault-agent/token
```